Suppose a developer ships a Model Context Protocol (MCP) server as the npm package `weather-mcp`. The package, with its code, is hosted by npm, just as PyPI or Docker Hub would host other packages with code and binaries. The link saying that the "weather v1.2.0" server corresponds to `npm:weather-mcp` lives somewhere else: in the MCP Registry, a preview service whose role is to hold metadata that refers to packages in those package registries.